A consultant keeps two windows open all day: a chat with Claude in one, a crowded workshop board in the other. She flips between them, retyping what the board shows so that Claude can follow along, and she wonders whether anything removes that step.

The Lucid connector's listing in the Claude marketplace makes a claim about exactly this problem. It says users "can now eliminate the bottleneck of context-switching and provide your AI with the visual context it needs to accelerate your work." Context-switching here is her habit of jumping from one tool to the other. The listing applies its claim to two cases: "jumpstarting a new process map" and "extracting insights from complex boards." Her workshop board is the second case. The basis is that the integration lets her search, retrieve, share and summarize Lucid documents right within Claude.